A developer arriving at Claude Fable 5.2 from an earlier model may be used to extended thinking, where `budget_tokens` is set by hand. With Claude Fable 5.2, the model makes its own decision about how much to think. The developer's control is the effort parameter, which the Claude API sets to `high` by default for this model. This always-on behavior is called adaptive thinking.